After tuning a subagent until it behaves well, a developer using Claude Managed Agents (beta) may want the coordinator held to that exact revision. A bare ID string in the roster names no revision; it references the stored agent's latest version. An object with only `type` and `id` pins the version that is latest at the moment the coordinator is saved. Choosing the number explicitly takes an agent reference with the `version` key, shown here in Python:

```python
"predefined_agents": [
    {"type": "agent", "id": test_writer.id, "version": 4},
],
```